Imagine an agent proposes a tool call against the wrong file, and the call is held for approval because its policy is `always_ask`, or `auto` with no determination. A developer attached to the Claude Managed Agents session with `ant beta:sessions connect` sees "Allow tool call?" where the input line was. "Yes" allows the call and "No" denies it. To deny and add something like "use the other file", the developer selects "No, and tell the agent why". The `ant` CLI then sends `user.tool_confirmation` with that text as `deny_message`.